A graduate student in linguistics has set aside several evenings to learn how to write better instructions for Claude. He wonders how much material there is and whether he should jump straight to the advanced topics.

Anthropic's Prompt Engineering Interactive Tutorial, in the anthropics/courses GitHub repository, is broken into 9 chapters. Each chapter consists of a lesson and a set of exercises, a structure designed to give learners many chances to write and troubleshoot prompts themselves. An appendix of even more advanced methods follows the chapters.

Skipping ahead is not how the course is intended to be used: it asks learners to "work through the course in chapter order." The student therefore opens `01_Basic Prompt Structure` first, does its lesson and exercises, moves on through Chapter 9, and leaves the appendix for the end.